**Since Scalable Capital offers this Claude plugin, Scalable must be checking what Claude tells me and standing behind its investment suggestions, correct?**

That belief is mistaken. The Scalable Capital plugin listing in the Claude marketplace says the opposite: "Scalable Capital does not review or monitor Claude and does not provide investment advice." It also warns plainly that "AI makes mistakes." As for whose terms apply, the listing states that Claude's responses and actions fall exclusively under Anthropic's terms. It closes the warning by placing the investment risk on the user, in the words "You bear the risks of investing."